Tracing a skill's usage back to the plugin that delivered it takes an identifier in the form that the Plugins API returns. Rows from `GET /v1/organizations/analytics/skills`, the Get Skill Usage endpoint of the Claude API (Claude Enterprise plan, `read:analytics` scope), carry exactly that ID. A null value does not prove that no plugin was involved, because Anthropic's plugins and plugins that aren't known both produce null. The field holding this value is `plugin_id`.